**Q: I stored my GitHub credential in a Managed Agents vault, so I assumed the repo mount reads its token from there too. Is that how it works in Java?**

The two credentials go in different places. In Claude Managed Agents (beta in the Java SDK), the vault is a credential store that holds the GitHub MCP credential, and you attach it to the session with `.addVaultId(vault.id())`. The mounted repository is a session resource that carries its own GitHub token in `authorizationToken`, such as a `ghp_...` token.

```java
var session = client.beta().sessions().create(SessionCreateParams.builder()
    .agent(agent.id())
    .environmentId(environment.id())
    .addVaultId(vault.id()) // vault with the GitHub MCP credential
    .addResource(BetaManagedAgentsGitHubRepositoryResourceParams.builder()
        .url("https://github.com/org/repo")
        .mountPath("/workspace/repo")
        .authorizationToken("ghp_your_github_token") // the repository's token
        .build())
    .build());
```

Keep the vault for MCP, and set the repository's token on the resource builder.